A web link shaped like `yourapp.ample.run` belongs to an app that has been given an easy-to-remember name on a hosting service Claude operates. Claude can put websites, web apps and APIs online there and update them every time the user changes something. The service is Ample Computer, offered as a plugin in the Claude marketplace, whose listing describes these features.